A security analyst at a medical billing company is drawing a map of every place an employee's typed question and the AI's answer can travel. She had planned to list Anthropic as a recipient.

Her company runs Claude Desktop on third-party (3P), the deployment mode that sends model inference to a provider the organization configures. On Amazon Bedrock and Google Cloud's Agent Platform, the app transmits user data, prompts, and completions only to the company's cloud service provider and to any remote MCP (Model Context Protocol) servers the company chooses to configure. Her map therefore shows the cloud provider plus one entry for each configured remote MCP server.

If the company uses Google Cloud's Agent Platform and has turned on data sharing for a Claude model, she adds Anthropic as well, because data sharing gives Anthropic access to prompts to that model and to the model's responses.